To tag a joining user with an identifier that recognizes them across sessions in a Component View integration of the Zoom Meeting SDK for Web, a developer adds one field to the join call. According to the Zoom plugin for Claude, found in Anthropic's knowledge-work-plugins repository, the awaited `client.join` call receives `sdkKey`, `signature`, `meetingNumber` and `userName`, plus a string under the key `trackingId`:

```javascript
await client.join({
  sdkKey: SDK_KEY,
  signature: signature,
  meetingNumber: meetingNumber,
  userName: 'User Name',
  trackingId: 'your-tracking-id-here'
});
```